Header dependency problems, the required order of includes, and MSBuild are the three subjects a Windows C++ developer can look up when a project using the Zoom Windows Meeting SDK fails to build. In the partner-built Zoom plugin, hosted in the GitHub repository anthropics/knowledge-work-plugins, the zoom-meeting-sdk-windows skill collects all three topics in one troubleshooting document, `troubleshooting/build-errors.md`.